Support staff at a moving-quote service paste identifiers into an internal chat bot without saying what they refer to. The bot's developer had planned a dropdown asking "person, key or workspace?" before each action on the company's Anthropic organization.

The Admin API's IDs already carry that information in a prefix. Members are `user_...`, API keys are `apikey_...`, and workspaces are `wrkspc_...`. Each Python SDK call takes the ID of its own kind as the first argument:

```python
client.beta.organization.users.remove("user_...")
client.beta.organization.api_keys.update("apikey_...", status="inactive")
client.beta.organization.workspaces.rate_limits.list("wrkspc_...")
```

The bot can therefore read the prefix and offer the matching actions: removing a member, deactivating a key, or listing a workspace's rate limits. These calls live under `client.beta.organization` in SDK releases from August 26, 2026 on, and an Admin API key (`sk-ant-admin...`) in `ANTHROPIC_API_KEY` is read automatically.